**Q: I thought only company admins could switch off bypass mode in Claude Code. I work solo and would like to stop myself from ever turning it on. Am I out of luck?**

You're not. The Claude Code setting that turns off bypass mode, `disableBypassPermissionsMode`, isn't restricted to administrators. Organizations typically place it in managed settings to enforce policy across their developers, which is probably where the impression came from, but the setting works from any scope.

An individual user can put `disableBypassPermissionsMode` in their own settings, such as the user settings file `~/.claude/settings.json`, and lock themselves out of bypass mode without any managed deployment.